**Q: I'm past the basics and curious what the middle stretch of Anthropic's GitHub prompting course looks like. Where does step-by-step thinking come in?**

Step-by-step thinking is Chapter 6 of Anthropic's Prompt Engineering Interactive Tutorial, titled "Precognition (Thinking Step by Step)." It belongs to the Intermediate level, which has four chapters:

- Chapter 4: Separating Data from Instructions
- Chapter 5: Formatting Output & Speaking for Claude
- Chapter 6: Precognition (Thinking Step by Step)
- Chapter 7: Using Examples

Each of these pairs a lesson with a set of exercises. The course is in the repository anthropics/prompt-eng-interactive-tutorial, and its README warns that it is no longer maintained and was written for models that have been retired.